**What happens under load if my Agent Proxy request hook is slow?**

Requests wait, and they can fail. The self-hosted Agent Proxy limits how many runs of the request hook, the `request` executable that passes, blocks, or answers requests, happen at once. `SELF_HOSTED_AGENT_PROXY_HOOK_MAX_PROCESSES` sets that limit. Once that many runs are in progress, further requests wait for one to finish. If no run ends within the timeout, the proxy answers 503. A slow hook holds its slot longer and makes both the waiting and the 503s more likely, so keep the hook fast.